Install as app, in beta in Claude Desktop, installs an artifact that Claude has made as a desktop app, and building that artifact starts in a chat. The user describes the app they want, and Claude makes it. Example requests include "Make a Pomodoro timer that lives in my menu bar," "Make a small Mac app that reminds me to stretch every hour," and "Make a Windows app that renames the photos in a folder by date."